**My `platformSettings` query for a chain came back with no results at all. That means something is broken or the platform was never set up in TRES, doesn't it?**

It doesn't. The tres-settings-management skill in the TRES Finance plugin for Claude Code describes empty `platformSettings` results in the TRES MCP GraphQL API as normal. The query returns only platforms or accounts that have explicit overrides, so an empty result means that the platform has no custom overrides and is using defaults. The skill tells Claude to explain to the user that the defaults apply.